**Letting a skill inspect project files without approval stops**

A security-check skill (a capability defined in a `SKILL.md` file) has to look through project files, and approval stops would interrupt it. Three Claude Agent SDK options handle this: one loads skills from disk, one permits all of them, and one pre-approves the inspection tools.

```typescript
for await (const message of query({
  prompt: "Check this project for security issues",
  options: {
    settingSources: ["user", "project"],
    skills: "all",
    allowedTools: ["Read", "Grep", "Glob"]
  }
})) {
  console.log(message);
}
```

The Python equivalent is `ClaudeAgentOptions(setting_sources=["user", "project"], skills="all", allowed_tools=["Read", "Grep", "Glob"])`. Other tools are not restricted by the list, and the managed setting `allowManagedPermissionRulesOnly` makes Claude Code ignore it.